A tunnel client can't be confirmed as connected from one reassuring label in claude.ai. For a Claude Enterprise MCP tunnel, the **Ready** status leaves that question open, so inspect the tunnel client's connection directly. A different label on the tunnel's page does explain a complete absence of traffic: while the page reads **Needs certificate**, no requests from Claude go to the tunnel.